**New automation and report analysis inside GitLab**

New automation entered GitLab developers' workflows in the form of small applications and scripts built as internal tools. Separately, GitLab teams that wanted insights from their data uploaded reports and asked questions about them. Both activities relied on the same assistant, according to Anthropic's case study of the company: Claude, which GitLab provided to team members through Claude for Work, the Claude Enterprise plan.